# Worked example: reading the Claude Code plugin cache

Claude Code stores copied plugins at `cache/<marketplace>/<plugin>/<version>/` under `~/.claude/plugins/`. The last path segment is the version that Claude Code computed at install, the same value it compares against `installed_plugins.json` to decide whether an update replaces the copy. Suppose a marketplace called `team-tools`, added by source, left these directories:

```
cache/team-tools/formatter/9f2c41ab07de/
cache/team-tools/linter/unknown/
```

**`formatter`** has an `archive` source and no `version` in its manifest or marketplace entry. Its twelve characters are a shortened SHA-256 digest. If the entry carries a `sha256` pin, they come from the pin, and otherwise they come from the downloaded file.

**`linter`** has an `npm` source and likewise sets no `version`, which yields `unknown`. That value also goes to a local-directory plugin when neither the plugin directory nor its marketplace is a git repository. This user tracks `~/.claude` in git, but that changes nothing, since Claude Code ignores a repository that encloses the install path.

A plugin from a marketplace hosted on claude.ai follows a different rule. Its version is whatever claude.ai records, so don't expect it to come from the manifest, whose `version` field goes unread.

Now look inside `formatter`. It has a lockfile and a `package.json` listing runtime dependencies, but `node_modules` is absent. If the plugin is enabled, `/plugin` and `claude plugin list` flag this state with a note saying either that the dependency install didn't finish or that it can't run for this plugin.